A licensing bureau's call center uses hosted Windows desktops that are wiped back to a clean image whenever someone signs out. Mei, the administrator, has confirmed that the pool can start Claude Desktop's virtual machine and asks whether the wipe calls for any further preparation.

It does. When Claude Desktop for Claude for Government is deployed on Windows virtual desktops that reset at sign-out, each user's Windows profile should be kept as well. This comes on top of the other virtual desktop condition: the hosting platform must expose nested virtualization, and the Cowork readiness check should pass on one desktop in each pool before users there get Cowork (the agentic workspace in Claude Desktop) or Advanced file analysis in Chat.

Mei arranges for every call center user's Windows profile to be retained before she rolls the app out.